Cache pre-warming, in Claude API prompt caching, targets one particular request: the first that arrives after a quiet spell. It is worth doing for latency only when a user can see that request's wait. Where nobody watches that first call, as in a background job, the technique is not justified on latency grounds. Pre-warming is billed, so a proposal to add it should state the cost next to the seconds it is expected to save.